**What UI components does the reference merchant agent in commerce-agents ship with before I add anything?**

Four come built in with the reference merchant agent of Anthropic's anthropics/commerce-agents repository, all in `merchant_agent/enrichment.py`:

- `present_metrics`
- `present_digest`
- `present_change_preview`
- `present_suggestions`

Two of them have roles spelled out in the commerce-merchant-operations skill. `present_metrics` builds a card by joining each pick from the snapshot, a queried series, a campaign or a recorded analysis, and drops the rest with a note, so the card never carries a figure the model authored. `present_change_preview` shows a staged change, meaning a write that has not yet touched live state, and can show an earlier change again. Any further component is something a vertical adds as an extension.